Of the three credential types that Claude Platform's Admin API accepts, two are keys that may go in either `x-api-key` or `authorization: Bearer`. The third is a token, and its place is the `authorization: Bearer` header. Getting it requires that the user hold the admin role in the organization. This credential is the access token with the `org:admin` scope, which a user can obtain by signing in through the `ant` CLI with the `--admin` flag.